**Git transfers and egress gateway traffic after a pause**

Git transfers through a self-hosted Claude Managed Agents server end within about 10 seconds after an agent is paused. The egress gateway takes longer: it can send credentials for 1 minute and keep connections for 2 minutes. If those windows are too long, for example while an agent is pushing to the wrong branches, stop the sandbox to end both kinds of traffic sooner.